`.design-sync/artifact.json` is the file where Claude records the link to a Design System artifact when Claude Code's `/design-sync` command publishes a React design system to claude.ai. Commit it to the repository so that later syncs, whether yours or a teammate's, update that same artifact. On Team and Enterprise plans, teammates also have to be made editors of the artifact before their syncs can publish to it.